**Q: A labmate told me that the Bio-Research plugin's parameter inventory counts "I just happened to start this way" as a possible reason something in a project is fixed. Is that true?**

Your labmate is right. During the Parameter Inventory, Phase 1 of the Parameter Fixation Strategy in the scientific-problem-selection skill of Anthropic's Bio-Research plugin, the scientist is asked why each fixed project choice is fixed. Five reasons are offered:

- A. the scientist's own expertise or passion
- B. lab resources or capabilities
- C. advisor requirements
- D. thinking it is the "best" solution
- E. historical accident, glossed as "you started this way"

This question is the third in the inventory. It follows listing the project's parameters as FIXED or FLOATING and counting the fixed ones.